**Writing a permission rule and its behavior in the TypeScript Agent SDK**

To express a rule, you must give a tool's name in `toolName`; adding a `ruleContent` string is optional. Allow, deny and ask are the only three behaviors, written as `"allow"`, `"deny"` and `"ask"`. The behavior is not a field of the rule object but sits beside the `rules` array in an update:

```typescript
{
  type: "addRules",
  rules: [{ toolName: "Projects" }],
  behavior: "deny",
  destination: "session"
}
```

In the TypeScript Agent SDK, the rule object's type is `PermissionRuleValue` and the three-value string type is `PermissionBehavior`.